A used-car marketplace writes vehicle descriptions with one prompt template and two Claude models, one for bulk dealer uploads and another for featured listings. The developer tuned the template on the featured-listing model with `/claude-api hillclimb`, which repeats a cycle of eval run, failure reading and code change. The score rose, and he intends to roll the template out everywhere.

One step remains. If the artifact being improved will serve more than one model, the winning version is re-run once on the other model or models before it is recommended, and the report gives per-model numbers. Failures are model-dependent, so a win measured on one model does not transfer by default. For the marketplace, that means running the winning template on the bulk-upload model and showing its score on a separate line.